After automating most of an ad policy, a policy analyst named Leila needs a list of whatever the automation does not cover, with an explanation she can hand to her reviewers.

The Claude Cookbook guide "Content policy enforcement with Claude" produces that list when Claude compiles policy prose into a JSON ruleset. Clauses that map to no field and no model judgment land in `uncompilable`, where each entry carries `policy_ref`, `policy_text` and a `reason`. With the ruleset in `compiled`, this Python prints them:

```python
for u in compiled.get("uncompilable", []):
    print(f" [{u['policy_ref']}] {u['policy_text'][:80]}… → {u['reason'][:100]}")
```

The sample compile in the guide, published August 13, 2026, listed two entries, both from clause 1.2 of its made-up policy. The gaming-license requirement needed an external lookup. The phrase "21+ preferred" was a stated preference rather than a requirement, so there was no violation to check. Neither example is compliance guidance.